The Go SDK, Java SDK and Ruby SDK for the Claude API matured on different schedules in 2025. Java moved from beta to its first stable release on March 31, 2025. Go moved from alpha to beta on that same day and reached its first stable release on May 22, 2025. Ruby launched in beta on April 9, 2025 and had its first stable release on May 21, 2025.